Steering in-progress work from another device, while Claude Code itself stays on your computer, is the job of Remote Control. A phone with the Claude mobile app or a browser pointed at claude.ai/code becomes the place from which you start or direct the session. Setup means running either `/remote-control` or `claude remote-control`, and the session can be in the CLI, Desktop or VS Code.